An open-source maintainer is writing the compatibility table for a documentation chatbot template. Users deploy it on whichever cloud they already have, and the template depends on cheaply reusing a long block of project docs in each request. She needs to know where that can be listed as dependable.

The feature is prompt caching, which lets the API resume from an already processed prompt prefix to cut cost and latency. It is stable on seven platforms:

1. Claude API
2. Amazon Bedrock
3. Amazon Bedrock (bedrock-runtime)
4. Claude Platform on AWS
5. Claude Models on Google Cloud (Anthropic managed)
6. Claude Models on Google Cloud (Google managed)
7. Microsoft Foundry

Her table can mark all seven rows as stable. Messages API requests still have to opt in with `cache_control`, at the top level or on individual content blocks.